Kwame does IT support for a family-owned group of car washes. The owner wants to add a marketing plugin to Claude and has asked him a simple question first: what outside service does it actually connect to?

For the Windsor.ai for Local Business plugin in the Claude marketplace, the answer is on its list of included parts. The plugin comes with a connector named Windsor Local Business, and that connector connects to `mcp.windsor.ai`. The plugin is described as running a local business's online presence from Claude through Windsor.ai, and its setup skill, `local-business-get-started`, includes signing in to the Windsor.ai MCP server. Kwame can tell the owner both the connector's name, Windsor Local Business, and the address it uses, `mcp.windsor.ai`.